**Sample unsafe categories for social media moderation with Claude**

Unsafe categories are the kinds of content that a moderation system treats as unsafe. A sample list for a social media platform moderating user comments with Claude has twelve entries: Child Exploitation, Conspiracy Theories, Hate, Indiscriminate Weapons, Intellectual Property, Non-Violent Crimes, Privacy, Self-Harm, Sex Crimes, Sexual Content, Specialized Advice and Violent Crimes. The list is an example and can be customized to an application's needs.